**Finding Claude Code and Cowork artifacts in organization analytics**

2026-08-17 is the first day for which artifacts from Claude Code and Cowork are counted in the beta organization Analytics API of the Claude API. A day before that date holds nothing but artifacts from claude.ai chat. Where they are counted, the Claude Code and Cowork artifacts appear under `text/html`. These rules apply to the artifact-creation object, `BetaAnalyticsArtifactActivity`.